A developer at a small sports-news site wants her script to ask Claude for a list of athletes and get back data her code can load. She would like to handle this by wording the request well, without changing how the model samples its output.

The Claude Cookbook has a recipe for this, "Prompting Claude for 'JSON mode'," written by Alex Albert and published on March 3, 2024. It demonstrates prompting techniques that get reliable JSON out of Claude without constrained sampling. The Python notebook covers slicing JSON out of a reply, prefilling the reply, and wrapping several JSON items in tags.

The notebook runs on the legacy model `claude-haiku-4-5`, because only Claude Haiku 4.5 accepts prefill (ending a request with a partial assistant message). If her output must match a JSON schema, current models offer structured outputs through `output_config.format`.